# One classification prompt compared with a compiled policy pipeline

The content policy enforcement cookbook in Anthropic's claude-cookbooks repository describes two ways to check content against a written policy with a language model.

| | Single prompt | Cookbook pipeline |
|---|---|---|
| What decides the verdict | The model | A rule engine of about 200 lines of plain Python |
| Model's role | Reads the policy and content, then answers | Claude compiles policy clauses into rules and extracts typed fields |
| Explanation | Prose the model generated | A trace of which rules fired and why |
| Policy change | A prompt edit | A new ruleset version |

The cookbook's README does not recommend the pipeline for every case. For one-off classification with "no policy-change story", it calls the pipeline overkill and says a single classification prompt does the job.

Testing the pipeline side takes two commands. The first, `uv sync --all-extras`, installs dependencies and is run from the repository root; a standalone setup uses `pip install anthropic python-dotenv` in its place. The second launches the evaluation and is run from the cookbook's own directory, `capabilities/content_moderation/`.

```bash
# repository root
uv sync --all-extras
# capabilities/content_moderation/
python evaluation/run_eval.py
```

The script `evaluation/run_eval.py` carries out the full 22-sample evaluation. It runs the whole pipeline against labeled samples from three domains: ad creatives, marketplace product listings, and comments and reviews. All companies and brands in that data are made up.